# How a skill spends Claude's context window

Anthropic's financial-services repository on GitHub includes a skill called skill-creator, located in the financial-analysis vertical plugin. It is a guide to writing skills, which are self-contained packages made of a required SKILL.md file and optional bundled resources (scripts, references and assets). One of its design principles is progressive disclosure, a three-level loading system for managing context efficiently.

At the first level is the metadata, meaning the skill's name and description. It runs to about 100 words and is always in context. The second level is the body of SKILL.md, which should be under 5k words and loads only when the skill triggers. The third level is the bundled resources, which Claude loads as needed. The guide calls this level unlimited, because scripts can be executed without being read into the context window.

Because the whole body loads on every trigger, skill-creator asks authors to keep it to the essentials and under 500 lines, so as to minimize context bloat. Content should be split into separate files as the body approaches that limit. Each split-out file has to be referenced from SKILL.md with a clear description of when to read it, so that the reader of the skill knows the file exists and when to use it.

The `assets/` directory holds files that are not intended to be loaded into context at all. They are used within the output that Claude produces, and the directory is included when the final output needs such files. The guide's examples are `assets/logo.png` for brand assets, `assets/slides.pptx` for PowerPoint templates, `assets/frontend-template/` for HTML/React boilerplate and `assets/font.ttf` for typography. Two benefits are stated: output resources stay separate from documentation, and Claude can use the files without loading them into context.